**Keeping unattended sessions moving past a dangerous delete**

So that unattended sessions keep going, Claude Code replaced a prompt with an immediate denial that comes with a hint for rewriting the command. The change is limited to bypass permissions mode in two places, VS Code and the Desktop app. It was made in version 2.1.309 and concerns the prompt for dangerous `rm` and `rmdir` commands.